Sponsorship deals for an esports tournament organizer go through a small tool that asks Claude for "the main points." The events team hoped to see logo placement and exclusivity terms. The finance team hoped to see payment dates. Neither group reliably finds what it came for, and the developer suspects a bug.

The cause is the request itself. No legal document has one correct summary, and when direction is unclear it can be difficult for Claude to determine which details belong. Optimal results come from identifying the specific information wanted in the summary.

The developer asks both teams what they look up in a sponsorship contract and writes the answers down as named categories: parties, payment schedule, exclusivity, branding rights and termination. That list goes into the prompt in place of "the main points," so Claude is told which details to cover.